An operations manager at a home care agency spends his week moving between staffing shifts, new client requests, invoices and urgent calls. He asks whether any company has put a language model to work across all of these jobs, or only on a single one.

Zingage is one case. Anthropic's webinar page says the company deployed Claude as the operational backbone for home care, across 400+ agencies. Five areas are automated: scheduling, intake, billing, compliance, and crisis management. That list covers the shifts, the new requests, the invoices and the urgent calls that fill his week. Victor Hunt, Zingage's co-founder and CEO, walks through the deployment in the on-demand session "From 0 to 1: How Zingage Built AI-Powered Home Care on Claude."